**Users of our coding assistant think it crashed: no events for several minutes, then a huge code block appears as the tool argument. We stream from the Claude API. Is it a bug?**

It's default behavior. The Claude API buffers and validates each tool-input parameter before sending any `input_json_delta` event (a streamed fragment of tool input) for it. When the parameter is a code block, file body or document, nothing arrives until Claude has generated all of it.

Adding this field to that tool's definition removes the buffering, so fragments stream as they are generated:

```json
"eager_input_streaming": true
```

The cost is that unbuffered input isn't validated for you and may be invalid JSON, so validate it against the tool's schema before running the tool. If your client has no way to handle invalid JSON, leave the flag off.